Suppose a terminal program is printing Claude's streamed answer and the user presses a stop key. The program needs to end the call to the Claude API before the reply is complete. In the Anthropic Rust SDK, which is async and currently in beta, the way to do that is to drop the stream. An unfinished non-streaming request, such as a `client.messages().create()` call still in progress, is also cancelled by dropping it.